An agricultural co-op's nightly job uploads an unchanged crop-planning plugin whenever the previous check errored. It has done so for several nights, and each new version comes back with the identical error.

The job needs a stopping rule, and the Plugins API on Claude Platform has one. If a new content scan of the same files ends `errored` with the same `reason` as before, those files should not be uploaded again. The next step is to contact support.

To apply this, the job records the `reason` from the first version's `content_scan` and compares it after the new scan. Suppose the first scan errored with `scan_did_not_finish`, for which getting a new scan is the right response. If that new scan also ends `errored` with `scan_did_not_finish`, the job halts its uploads of those files and alerts someone to contact support.